Claude Cowork, a mode of the Claude desktop app, takes three inputs from the user: a folder on their computer to work in, connections to the apps where their work lives (Gmail, Slack, Google Drive and their calendar are examples), and a description of what they want done. From there, Claude makes a plan, works through its steps, draws on whichever tools and files it needs, and saves a real deliverable back to that folder.